**Q: Finance wants our Claude API spend down, product says answers can't get worse. I built the eval. Now what?**

Run `/claude-api cost-optimize`. It is the claude-api skill's command for reducing a Claude app's spend while quality holds, and it is the follow-on when an eval from `/claude-api build-eval` was built for that purpose. The eval (your reviewed inputs, runner, grader and baseline score) is how you measure the quality that product cares about. If `/claude-api cost-optimize` was what sent you into eval building in the first place, finish deciding whether to commit the eval and then return to that workflow.